# Welcome letter to the new owner of our browser executor

You are taking over the service that runs tool calls for Claude's browser use tool (`browser_toolset_20260801` on the Messages API). Claude asks for an action, our executor performs it in a browser we host, and we answer with a `tool_result`. Three things about those results are worth knowing on your first day.

First, a result is the point where data leaves us. The browser session lives in our environment, and so do the files the browser downloads and the files we upload through it. Once we put a screenshot, page text or tab state into a result, that material is part of the API request and follows the request's retention terms: the standard policy, or a zero data retention arrangement for those who have one.

Second, a result costs tokens. Standard tool use pricing applies to browser use. Each screenshot or `zoom` image we send back is billed as image input, and text is not free either. An accessibility tree, the text of a page and a batch of console or network entries all consume tokens.

Third, two kinds of result have blind spots. The members `read_console` and `read_network` report console and network entries, but only those our browser automation is able to capture, and only from the moment it attached to the tab. An error logged earlier than that is absent from what we can return. When a log looks emptier than you expected, check when the automation attached before you suspect the page.